A copy, in Claude Desktop on third-party (3P), is an administrator's move of a user's data folders to a new device, and it carries things that a zip-file export does not. An export leaves out live artifacts and the comments on designs and slide decks. After an import, every folder used by projects and scheduled tasks has to be added again, which favors a copy when there are many folders. On Windows, an import also leaves out Code sessions and Code scheduled tasks that use folders on a mapped network drive.